A Zoom Scribe fast-mode request, sent to `POST /transcribe`, has two required fields: `file` and `config`. Fast mode is the synchronous way to transcribe one short file. The Scribe skill of the partner-built Zoom plugin (anthropics/knowledge-work-plugins) lists seven common options inside `config`: `language`, `word_time_offsets`, `channel_separation`, `timestamps`, `output_format`, `profanity_filter` and `diarization`. The skill presents these seven as the common choices.